A lab technician runs Claude Code on a Mac and texts it about analysis scripts. He prefers that the list of who can reach the assistant come from one file he maintains, and he would like that file kept in a folder of his choosing. Two environment variables in the iMessage plugin for Claude Code cover this.

Setting `IMESSAGE_ACCESS_MODE` to `static` disables runtime pairing, and the plugin reads `access.json` only. The variable has no default value.

```sh
IMESSAGE_ACCESS_MODE=static
```

The second variable, `IMESSAGE_STATE_DIR`, overrides where `access.json` and pairing state live. Left alone, it defaults to `~/.claude/channels/imessage`, so that is where he finds the file before moving anything. The schema for `access.json` is documented in the plugin's ACCESS.md, along with DM policies, groups and self-chat.